**Questions and answers on Cooking with Claude and its SRE agent session**

**What is Cooking with Claude?**
It is a series of live sessions from Anthropic. The people who wrote a build take viewers through it and respond to questions in real time. The builds come from Claude Cookbook.

**What does Claude Cookbook contain, and who writes it?**
Claude Cookbook is a library of practical guides and runnable examples for building with Claude, and it is free and open. Its authors are Anthropic's Applied AI team and community contributors. Each example is a complete, working build that shows a task end to end in code meant to be run and adapted.

**Which session covers incident response?**
The session is titled "Cooking with Claude: Building an SRE Incident Response Agent", where SRE means site reliability engineering. Its presenter is Gagan Bhat of Anthropic's Applied AI team. The agent is built with Claude Managed Agents and assembled from end to end, live in the terminal. The webinar can be watched on demand.

**What tools does that agent use?**
It uses two kinds together. One is the built-in toolset of Claude Managed Agents, and the other is a set of custom tools that the developer's own application handles.

**How can a developer see what the agent did?**
The Console provides full observability for the build, and reading the full session trace in the Console is one of the skills that the webinar teaches.